A finance analyst asks an engineer for tokens per customer question in a Claude-based billing assistant. Each question triggers several model calls with tools in between. The engineer charts the token attributes on the outermost step of each run, and the chart comes back empty.

The assistant uses the Messages tool runner in the Anthropic SDK, which loops through requests and tool uses. With OpenTelemetry tracing, the SDK wraps the loop in an `anthropic.messages.tool_runner` span, and that span doesn't have usage attributes.

Token usage has to be read from its children. Every request in the loop has an `anthropic.messages.create` span under the runner span, so the engineer selects those children for each `anthropic.messages.tool_runner` span and sums their usage. That sum is the usage for the whole loop, which answers the analyst's question.